**Suppose a Claude structured outputs response doesn't fit my schema. Would anything in the API response tell me?**

That depends on the model. Structured outputs make Claude's responses follow the schema you send in `output_config.format`, but in rare cases a response might not match it. On models later than Claude 5.5, a stop reason can tell you when this has happened, so it is worth checking the stop reason before handing the JSON to the next step of your code.

That signal is stated only for models later than Claude 5.5. Claude 5.5 and earlier models have their own separate structured outputs guidance, so consult that if you run one of them.